**Handoff note: the summarizer agent is yours next week**

Hi Priya,

Here is what you need to run our Claude Managed Agents setup while I'm away. Everything goes through `ant`, the command-line tool for the Claude API.

**The definitions live in the repo.** Agents, environments and similar resources are version-controlled files that we apply with `ant apply`. When you need an ID after applying, open `claude-lock.json` and look under `resources`. The entry called `./agents/summarizer.md` is named after the summarizer's file, and its `id` is the agent ID you give to `ant beta:sessions create`. The environment's ID is found the same way.

**You can delegate the routine checks.** Install `ant` and authenticate it first; after that, Claude Code can run the CLI on your behalf. We wrote no glue code for this, and none is required: Claude Code issues the `ant` commands, parses the structured output and works from the results. Two requests I make often:

- "List my recent agent sessions and summarize which ones errored."
- "Upload every PDF in `./reports` to the Files API and print the resulting IDs."

**When a scripted call fails.** An API error makes `ant` exit with code 1, so our scripts branch on that:

```bash
if ! ant beta:agents retrieve --agent-id "$AGENT_ID" 2> agent-error.log; then
  echo "lookup failed, see agent-error.log"
fi
```

The redirect matters because all of the error detail goes to stderr. In the log you will see the method, URL and response status first, with the response body after them.

Thanks,
Tomás